A florist, Esteban, has a newly built and tested routine for reviewing standing orders. He knows he will forget its formal name, and what he really wants is for it to happen each week while he is at the flower market.

Step 6 of the `build-agent` skill in Anthropic's Small Business plugin covers both points. Claude is told to add the new skill to `smb-router`, the router through which plain-English requests reach skills, and to record the trigger phrases the owner actually uses. Whatever Esteban naturally says to ask for the review is what gets recorded. If the task is recurring, as his is, Claude is told to offer to schedule it. The skill explains that scheduling converts "a skill I could run" into "something that happens without me," which is the outcome the owner wanted.